An agent and an environment have to exist first, each created on its own, before a session can be opened for rubric-graded work. Once a developer holds both objects, their IDs are passed in to get a session that can then receive an outcome, the definition of the end result. In the Python SDK for Claude Managed Agents (beta), with `client = Anthropic()`, the method that does this is `client.beta.sessions.create`:

```python
session = client.beta.sessions.create(
    agent=agent.id,
    environment_id=environment.id,
    title="Financial analysis on Costco",
)
```